**Stable and changeable identifiers in Jira**

Jira often offers two ways to point at the same object, and only one of them stays fixed. The endpoint reference in the jira-api skill (jira plugin, anthropics/claude-tag-plugins) spells out the pairs.

| Object | Changeable form | Stable form |
|---|---|---|
| Issue | Key, such as `PROJ-123` | Numeric `id` |
| Custom field | Display name | Field `id` |

Issues are the first case. Most Jira Cloud REST endpoints take the key or the numeric `id`. Moving an issue to another project can change its key, whereas the number persists.

Custom fields follow the same pattern. In the REST API, every custom field shows up as `customfield_NNNNN`, and `/rest/api/3/field` supplies the mapping. The display name is not stable, but the `id` is. JQL, the issue search language, has its own two notations for a custom field clause: `cf[NNNNN]` uses the number, and `"Custom Field Name"` uses the name in quotation marks.

Users are identified differently depending on the deployment. The reference targets Jira Cloud, where a user is known by `accountId`, while Server/Data Center uses `name`. That deployment differs in three other ways. Its API sits under `/rest/api/2/`. It authenticates through Basic auth with username+password or through a PAT (personal access token) sent as `Authorization: Bearer`. Its `description` and comments are plain text in wiki markup, not ADF, the format that Cloud expects in fields such as a worklog `comment`.